**Token Counting, Models, Org Management and Compliance APIs, and Computer Use, under Anthropic's BAA**

The Token Counting API, the Models API, the Org Management API, the Compliance API and Computer Use are eligible under Anthropic's Business Associate Agreement (BAA) on the Claude Platform first-party API. On a HIPAA-ready API organization they are covered as Eligible Services under versions of the BAA accepted after 4/1/26. Using the first-party API with protected health information (PHI) also requires the Primary Owner to sign a BAA and then contact their Anthropic contact or the Sales team to get it turned on.